Two weeks before a demo, the founder of a phishing-simulation startup wants to try Claude Mythos 5.1 and goes looking for a plan upgrade that would unlock it. The route to this model is an application. Claude Mythos 5.1 is available only to organizations that have been verified through one of Anthropic's verification programs.

There is more than one such program, and the Cyber Verification Program is one example. The founder's next step is to work out which program covers the startup's use case and apply to that one to request access. Verification applies to the organization, so it is the startup that has to be verified. Until then, the demo plan should not depend on `claude-mythos-5-1`, whose status is listed as Active (verification required).